# How to enroll a parent organization in Claude centralized management

Centralized management (beta, Enterprise plans) moves company-wide settings into a console at admin.claude.com. The parent organization represents your company, and child organizations are the individual Claude organizations under it.

**Warning:** enrollment is irreversible and can finish the moment someone starts setup.

## Before setup

1. Check that the parent is allowed to enroll. It isn't if any child organization is HIPAA-enabled, or if all of its children are Team plans.
2. Confirm that you're an eligible admin: the Primary Owner of a Claude Enterprise or Team organization, or an Admin of a Console organization.
3. If your network uses tenant restrictions, copy the parent organization ID from Organization settings > Organization and access in Claude, or from Settings > Organization in Console.
4. Add that ID to the allowed list in the `anthropic-allowed-org-ids` header, leaving the existing IDs in place. Without it, parent owners and admins on that network can't manage the parent console. The child organizations you administer must be listed too, or setup may fail.

## Setup

1. Start setup at admin.claude.com.
2. Propose parent admins from the organizations you administer. Starting setup counts as those organizations' approval.
3. Wait for the eligible admins of any remaining child organizations, who can nominate their own admins and approve. The final approval enrolls the parent. If you administer every child, enrollment is immediate.
4. Select "Done" when setup finishes.

## Afterward

Each proposed person who remains eligible at completion becomes a parent organization owner, and owners can add admins on the Admin roles page. The General page displays the parent organization ID and lets you change the parent's name, which shows wherever the parent is named, including the organization switcher.